**Checking my understanding of the Zoom Video SDK for Web: when another participant turns their camera on or off, my code handles an event and attaches or detaches their video itself?**

That's correct. The event is `peer-video-state-change`, and the video-sdk skill of the partner-built Zoom plugin, in Anthropic's knowledge-work-plugins repository, marks listening for it as critical. When `payload.action` is `'Start'`, the handler calls `stream.attachVideo()` with the participant's ID and appends the returned element. For any other action, it calls `stream.detachVideo()`.

```javascript
client.on('peer-video-state-change', async (payload) => {
  if (payload.action === 'Start') {
    const element = await stream.attachVideo(payload.userId, VideoQuality.Video_360P);
    container.appendChild(element);
  } else {
    await stream.detachVideo(payload.userId);
  }
});
```

Here `stream` is the media stream obtained after joining, and `container` is the DOM element that holds the video.